In-house counsel who own many matters need to open them consistently, review them together, study one closely, record events and retire finished ones. Anthropic's `litigation-legal` plugin in claude-for-legal assigns a skill to each job. Opening a matter with uniform questions, a matter file and a log row is `matter-intake`. The view of risk, deadlines and staleness across the log comes from `portfolio-status`, and the deep read of a single file and its history from `matter-briefing`. Appending an event and refreshing `last_updated` falls to `matter-update`, while archiving with the outcome captured is `matter-close`.